**I built an alert for Inference hooks trips, the breaker tripped, and nothing fired. Admins did get a notice in claude.ai. What did I miss?**

Check whether the Compliance API is enabled for your Claude Enterprise organization. The two signals are separate. Administrators are told about a circuit breaker trip in the claude.ai notification center, while your monitoring depends on the organization's Activity Feed, and a trip is written there only when the Compliance API is enabled.

With that in place, have your SIEM or other monitoring tool ingest the feed and match on this activity:

```
inference_hooks_circuit_breaker_tripped
```

Your security team or vendor can then alert on trips from tooling they already run.